The designated Core Maintainer is the person whom the Core Maintainer group picks to resolve an escalation from a Model Context Protocol (MCP) Working Group or Interest Group and report back to the group. Under SEP-2149 (Final, created 2025-01-15), this person should not share organizational affiliation with the parties involved. The designated Core Maintainer takes one of three actions: providing binding guidance, requesting more information, or recommending that the full Core Maintainer group deliberate.